Seeing Anthropic call your encryption key, but not once per API request, is the normal pattern for Enterprise Frontier Safeguards (beta) on Claude Platform. The calls begin only after the key takes effect, which can take up to a day after saving on a workspace that already serves traffic. What deserves scrutiny is the caller: anyone outside your team should be the identity named on the setup page for the key's service. All of this is visible in the audit log of your customer-managed key.